**Latency search for a Claude-powered app**

The latency search is the procedure to use when the goal of improving a Claude API application against an eval is to cut response time. It works in two stages. First it measures model choice, the `effort` setting and `thinking` together. Then it takes the best of those configurations and tries the remaining changes on them in combination. An eval hill-climb, the loop that applies one change per round and reruns a fixed eval, cannot test combinations this way, so the latency search suits this goal better.